When an organization switches on its setting for the unified Chat and Cowork experience, the Claude Compliance API activity feed keeps a record of the change. That record names an `actor` and may include `previous_value` and `current_value`; each of these can be a boolean, null, or absent. To list only these events, filter the feed by the type `org_chat_cowork_unified_enabled` (object name `OrgChatCoworkUnifiedEnabled`):

```
GET /v1/compliance/activities?activity_types[]=org_chat_cowork_unified_enabled
```